**Syncing the fixer's definitions and getting a Sentry credential into the vault**

Webhook-started sessions in the Sentry autofix quickstart need an agent, an environment and a vault, and that vault needs its own Sentry credential. Definitions for all three live under `agents/issue-fixer/`, where `ant apply` keeps them in sync with Claude Managed Agents. One script covers both jobs: it runs `ant apply` first, and then, if the vault holds no Sentry credential, it runs `npm run sentry-login`. That script is:

```bash
./agents/setup.sh
```